`claude plugin disable` in Claude Code refuses to turn off a plugin that is still required, and there are two such cases. When another enabled plugin depends on it, the command fails and names the dependents that you have to disable first. When your organization requires it as a synced plugin, the kind synced from claude.ai, the command fails and saves nothing.

```bash
claude plugin disable formatter
```